For production use of Anthropic's healthcare fraud-detection skill (anthropics/healthcare), state Medicaid exclusion lists should come straight from the states, through each one's OIG or Medicaid Integrity page, according to the skill's REFERENCE-DATA.md. ProviderTrust keeps an index of those exclusion sources at providertrust.com/exclusion-sources. The reason for going to the states is licensing: the aggregated feed that the skill otherwise draws on is restricted to non-commercial use under CC-BY-NC, and that feed is the one published by OpenSanctions.